`client.skills.create` in the Anthropic Python SDK creates a custom skill for use with Claude Managed Agents (beta). Its `files` argument takes the output of `files_from_dir`, imported from `anthropic.lib` and pointed at the skill directory containing `SKILL.md`. The returned object exposes `id` and `latest_version_id`.

```python
import anthropic
from anthropic.lib import files_from_dir

client = anthropic.Anthropic()

skill = client.skills.create(
    files=files_from_dir("example_skill"),
)

print(f"Created skill: {skill.id}")
print(f"Latest version: {skill.latest_version_id}")
```